An airline's rebooking-assistant team was handed a Claude API key that is scoped to the whole organization, and they need their terminal commands to target their own workspace. The `ant` CLI covers this with its global `--workspace-id` flag. The value is a workspace ID, which begins with `wrkspc_`, and `ant` sends it as the `anthropic-workspace-id` header.

```bash
ant beta:agents list --workspace-id wrkspc_...
```

Setting the `ANTHROPIC_WORKSPACE_ID` environment variable has the same effect, which suits a session where every command goes to one workspace.

One group of commands treats the flag name differently. Admin API commands define a `--workspace-id` of their own, and there it names the workspace that the command manages. A teammate who writes Admin API commands should read the flag with that meaning.